**`--output <path>` in the MCP Inspector CLI**

`--output <path>` makes the MCP Inspector CLI write the result of a run to a file instead of stdout. The companion flag `--output-format` controls what goes in the file, and its default value, `json`, writes the whole result pretty-printed. The example below saves a server's tool list to a file named `tools.json`, with `<server>` standing for the server target.

```bash
mcp-inspector --cli <server> --method tools/list --output tools.json
```